A team building smart thermostat firmware reorganizes often: repositories move and vendor sites come and go. Each time, someone files a request to have Claude's Slack access adjusted by hand, and the platform engineer would like the release pipeline to do it.

Claude's access there comes from a Claude Tag Bundle, a named set of access attached to Slack channels or workspaces. The Claude Tag API, a beta for Claude Enterprise organizations only, attaches and detaches Bundles. It also changes parts of an existing one, including:

* Instructions for Claude
* GitHub repositories
* Plugins that the Bundle loads
* Credentials for outside services
* Allowed and blocked domains

When the firmware code moves, the pipeline can change the Bundle's GitHub repositories. Making such changes takes an Enterprise Admin API key with the `write:claude_tag` scope.